**Q: I'm about to set up Anthropic's Small Business plugin and I heard it reads my website first. Does that make onboarding longer?**

It isn't meant to. The plugin's onboarding skill, smb-onboard, has a website-research reference file in the anthropics/knowledge-work-plugins repository, and that file tells Claude to read the owner's site in order to drop interview questions the site already answers. The onboarding interview is where Claude asks the owner about the business, and the website step is supposed to replace part of it. It is not supposed to become a separate research phase stacked on top of the interview. With the site read included, onboarding should still finish in 15–20 minutes.